`"tools": []` (or `null`) in an `agent_with_overrides` object asks Claude Managed Agents to run one session with its tools cleared. The request returns a 400 error when the session's effective `skills`, meaning the skills left after overrides are applied, is non-empty. Skills require the `read` tool. For an agent that has skills, this Python call fails, since the omitted `skills` field is inherited:

```python
client.beta.sessions.create(
    agent={"type": "agent_with_overrides", "id": agent.id, "tools": []},
    environment_id=environment_id,
)
```